**Questions developers ask while reading preserved-thinking results**

These answers concern the Claude API on models with preserved thinking, such as Claude Fable 5.2 and Claude Haiku 5.5. On these models a `thinking` block stays valid only while the `system` prompt, `tools` and messages before it are sent unchanged. The *probe* is a script that replays a fixed slice of test conversations and counts dropped thinking blocks. The *first-break pair* is the two requests where a conversation's history first differs.

*The diagnosis kind says `multiple`. Where is the list of edits?*
The response doesn't contain one. When several edits hit one request, the API reports the earliest only, and the diagnosis header names the cause of the first failing block. Running `prefix_diff.py` on the first-break pair prints every edit, one line each.

*I removed one edit and the probe reports identical breaks. Should I back it out?*
Not on that evidence. Any edit left on the first-break pair holds the drop count where it was, so one correct fix among several is invisible to the probe. Check whether the fix's line has left the `prefix_diff.py` output, and save the end-to-end probe run until no lines remain on that pair.

*One conversation got much better (or much worse) after my change. Is that enough to decide?*
No. Keeping or reverting is decided on the slice as a whole, and a swing in a single conversation settles nothing in either direction.

*Why does the turn number of a break matter?*
Every thinking block after the edit point is lost, so an early break costs more blocks than a late one. A cause that breaks all conversations at turn 2 should be fixed before a cause that breaks one in ten at turn 30.